**Q: One of our customers wants to keep their Claude retention data in a bucket they own. With Enterprise Frontier Safeguards, who does what? Do we create the bucket for them?**

No, the customer creates it. When a customer holds their own bucket with Enterprise Frontier Safeguards (EFS) on Claude Platform, the work is split between you. You, the platform, register their bucket, which can be Amazon S3 or Google Cloud Storage. The customer creates that bucket on their side, and they also create any key that is involved. Once that is done, you link a workspace to the customer. EFS is in beta, so talk to your Anthropic account team before you attach the bucket or register a key.